While recording a video course on agent frameworks, an instructor builds a comparison slide with a row for every part of the product she is demonstrating: agents, sessions, environments, scheduled runs. She has left the HIPAA column empty, expecting to look up a different answer for each row.

One answer fills the whole column. Claude Managed Agents, Anthropic's pre-built agent harness that is in beta, is not eligible for HIPAA, and that status applies to all Managed Agents sub-features. The product is stateful, storing conversation history, sandbox state, and outputs server-side, and for that reason it is not currently eligible for HIPAA Business Associate Agreement (BAA) coverage. The self-hosted exception that exists for Zero Data Retention is not a HIPAA exception. A related setup rule is worth a footnote on her slide: cloud and self-hosted sandboxes require an organization without HIPAA readiness enabled.